**Transcript of a planning call: a verified security team that wants Claude Mythos on AWS**

**Lead:** We passed the Cyber Verification Program. Can we call Claude Mythos 5.2 through Claude Platform on AWS?

**Architect:** Anthropic's docs don't list it there. It is available on the Claude API and on Claude Models on Google Cloud (Anthropic managed). For any other platform, we have to confirm on the model's docs page.

**Lead:** What about dropping back to Claude Mythos 5.1?

**Architect:** That one is not offered on Claude Platform on AWS.

**Lead:** How does Claude Mythos 5.2 relate to Claude Fable 5.2?

**Architect:** They are one model, matching in capabilities, limits, per-token pricing and API behavior. Claude Mythos 5.1 pairs with Claude Fable 5.1 in the same way, except that the check on edited conversation history is enforced by default for Claude Mythos 5.1 on the Claude API, Vertex and Foundry. Both Mythos versions require a verified organization.

**Lead:** Our scanner still runs on Claude Mythos 5. Could we spread load over all three Mythos versions for more throughput?

**Architect:** No. Claude Mythos 5.2, 5.1 and 5 share a single combined rate limit. Fable is arranged differently: Claude Fable 5.2 has its own limit, while Claude Fable 5.1 and Claude Fable 5 share a pool. Priority Tier is absent on Claude Fable 5.2 and 5.1.

**Lead:** Does the scanner need changes to upgrade?

**Architect:** It never checks for `stop_reason: "refusal"`. Claude Mythos 5 ran no safety classifiers, so that value does not occur on it. Claude Mythos 5.1 runs safeguards that depend on the access program, and the code has to handle refusals there.